Measuring success, making tradeoffs and maintaining accountability all get harder as an AI program scales if nobody is the single owner of its costs and outcomes. That is Anthropic's claim, made just after citing Accenture's September 2026 Tokenomics finding that 42% of organizations lacked such an owner. It appears in the September 2026 article "Deploying AI from pilot to production."